`ANTHROPIC_AUTH_TOKEN`, like `ANTHROPIC_API_KEY`, beats login profiles in the credential order of `ant`, the Anthropic CLI for the Claude API. A stale value of either variable left exported overrides every profile saved by `ant auth login`, which makes it the CLI's number one auth trap. `ant` prints a note on stderr when it happens. From `ant` 2.17.0 there is a single exception: a profile passed with the `--profile` flag is not overridden. Unsetting the variable lets the profile take effect.